**Design note: an internal dashboard for Claude Enterprise spend approvals**

*Goal.* Admins in our Claude Enterprise organization want one screen to see member limits and to answer members who ask for more. The Spend Limits API covers this: it sets a limit per member, shows where each limit is inherited from, and lets us act on requests for a higher one.

*Out of scope.* Charts of cost over time and per-user usage reports belong to the Analytics APIs or the Usage and Cost Analytics API, so this dashboard does not build them from spend limit data.

*Members view.* The table comes from `GET /v1/organizations/spend_limits/effective`, which returns all current members with their effective limit (the one resolved after inheritance), its `source`, and period-to-date spend. A single configured limit is read with `GET /v1/organizations/spend_limits/{spend_limit_id}`. The "set override" button calls `POST /v1/organizations/spend_limits`, and "clear override" calls `DELETE /v1/organizations/spend_limits/{spend_limit_id}`.

*Requests view.* The queue loads from `GET /v1/organizations/spend_limit_increase_requests`, and a detail panel uses `GET /v1/organizations/spend_limit_increase_requests/{id}`. These give the admin the context for a decision. The two actions map to `POST /v1/organizations/spend_limit_increase_requests/{id}/approve` and `POST /v1/organizations/spend_limit_increase_requests/{id}/deny`. Together the two views use all eight endpoints of the API.

*Credentials.* The backend needs an Enterprise Admin API key, which our primary owner creates in claude.ai while selecting its scopes. Tables and detail panels issue `GET` calls and need `read:spend_limits`. Setting, clearing, approving and denying are `POST` or `DELETE` calls and need `write:spend_limits`. Because the dashboard both reads and writes, we will ask for both scopes.